**Restoring parallel tool calls by fixing the history**

To get parallel calls from a Claude API agent that works through its tools sequentially, inspect how the application records tool output. If each result occupies its own turn, collect them and send them together. Four finished calls, for instance, would be answered by one user message holding four `tool_result` blocks. The likely cause behind the sequential pattern is message history formatting.